**What `claude-lock.json` holds and why it is committed**

`claude-lock.json` is output of `ant apply`, the Anthropic CLI command (`ant` 2.18.0 or later) that syncs Managed Agents files to the Claude API. It records the ID of every resource the command manages. The first run writes it in the directory where the command is run, so the repo root is the place to run it. Commit it with the resource files. With the lock file in place, no paths have to be typed, and every tracked file is reconciled:

```sh
ant apply
```